**How to guard a Claude fallback chain against oversized jobs (Python SDK)**

A fallback chain is an ordered list of models that an application tries in turn. When the last entry has smaller limits than the first, a job that fit at the top can fail to fit at the bottom. The steps below prevent that on the Claude API.

**1. Know which entries are interchangeable on size.** The six Active Opus models, `claude-opus-5-6`, `claude-opus-5-5`, `claude-opus-5`, `claude-opus-4-8`, `claude-opus-4-7` and `claude-opus-4-6`, all have 1M context and 128K max output. Opus is the biggest current family, and a chain built within it never shrinks.

**2. Do not treat the 4.x generation as one group.** Five 4.x models are still current and Active. The three Opus 4.x models and `claude-sonnet-4-6` keep the 1M and 128K limits, but `claude-haiku-4-5` has 200K context and 64K output.

**3. Filter the chain with live limits.** The Models API returns the context window as `max_input_tokens` and max output as `max_tokens`. Here `client` is a Python SDK client.

```python
CHAIN = ["claude-opus-5-6", "claude-opus-4-8", "claude-haiku-4-5"]

def eligible(need_input, need_output):
    fits = []
    for alias in CHAIN:
        m = client.models.retrieve(alias)
        if (m.max_input_tokens or 0) >= need_input and (m.max_tokens or 0) >= need_output:
            fits.append(alias)
    return fits
```

A job with 120K tokens of input and 90K tokens of output drops Claude Haiku 4.5 from the result, because the output exceeds 64K even though the input fits.

**4. Swap the Haiku entry if large jobs need it.** Any workload above 200K context or 64K output is too big for Claude Haiku 4.5. Claude Haiku 5.5 (`claude-haiku-5-5`) provides 1M context and 128K output within the Haiku family.